At a startup that makes a customer-support chatbot for retailers, a backend developer is asked to switch on Anthropic's safeguards program for the retailers. She plans to try it in whichever Claude organization she happens to be signed in to.

Offering Enterprise Frontier Safeguards (EFS) to customers on Claude Platform has firmer prerequisites. An Organization Admin carries out every setup step, and does so in the organization that carries the customers' traffic. Anthropic must also have approved the company to offer EFS before setup begins. Approval has a limit: not every approved company can offer EFS for a promptable offering, so the startup should establish whether that case applies to it. The developer's first moves are to confirm the approval, identify the organization that serves the retailers, and involve an Organization Admin of that organization.